A company's dev machines get a new address whenever they're recreated. Engineers run a small internal script to print today's host, then paste it into Claude Desktop before starting a remote Claude Code session.

The managed setting `sshHostCommands` gives users SSH connections whose host comes from a command, and these appear alongside their own connections. Its delivery rule is strict: Desktop reads it from the managed settings file or MDM policy on the computer and ignores it in server-managed settings, so pushing it remotely has no effect.

It requires Claude Desktop v3.6556.0 or later on macOS or Linux, or v4.16336.0 or later on Windows, and the user must be signed in with a Claude account. On Windows, Desktop also has to connect through the OpenSSH client.